**A conversation about retiring an old workspace's key**

Two engineers have just moved their Claude Platform traffic off a workspace that used a customer-managed encryption key (CMEK), a key held in their own key management service (KMS).

**Ines:** Remind me why we built a second workspace.

**Tomas:** A workspace can't change its key. Creating a new workspace with the other key and moving traffic over is the route Claude Platform offers.

**Ines:** The old one is archived now. I'll click **Delete encryption key** in the Claude Console.

**Tomas:** It won't go through. That action is available only while no workspace uses the key, and archived workspaces still count. It also removes Claude's record pointing to the key, which is a different thing from deleting the key in our KMS. Once a record is deleted, there's no undo.

**Ines:** Then I'll schedule the key for deletion in the KMS.

**Tomas:** Only if we're finished with that data. Scheduling deletion sits with deleting the key and destroying its material: Anthropic holds no copy and can't recover what the key protects. That holds whether the key is in use or already unavailable.

**Ines:** What if I want Anthropic's access off but might change my mind?

**Tomas:** Disable the key or revoke Anthropic's access. The key becomes Unavailable and requests fail. Re-enabling it, or restoring access, makes it In use again.

**Ines:** So disabling freezes everything in place.

**Tomas:** It doesn't. Retention periods continue while the key is disabled, and requests that failed in the meantime aren't retried.